**Q: Which kinds of IP can the ip-legal infringement triage handle, and do I need to know which one I have?**

Four rights are covered, plus an option for when you don't know. The `infringement-triage` skill in Anthropic's claude-for-legal repository has Claude ask at the top, "Which right are we triaging?", and list five answers:

1. **Trademark:** confusion, dilution or false advertising.
2. **Copyright:** substantial similarity, fair use and DMCA safe harbor.
3. **Patent:** a claim-chart first pass, with a literal read plus the doctrine of equivalents.
4. **Trade secret:** secrecy, reasonable measures and misappropriation.
5. **Mixed / not sure:** you describe the facts and Claude picks.

If you choose "not sure", Claude is told to help you sort out which rights your facts involve.